**How is the expected signature for a Zoom Scribe webhook computed?**

The Scribe batch example in the partner-built Zoom plugin for Claude (anthropics/knowledge-work-plugins) shows it in a JavaScript function, `verifyZoomWebhook`:

```js
import crypto from 'crypto';

function verifyZoomWebhook(rawBody, timestamp, signature, secret) {
  const message = `v0:${timestamp}:${rawBody}`;
  const expected = `sha256=${crypto.createHmac('sha256', secret).update(message).digest('hex')}`;
  return crypto.timingSafeEqual(Buffer.from(signature), Buffer.from(expected));
}
```

First it builds a message from `v0`, the timestamp and the raw request body, joined by colons. It then computes an HMAC-SHA256 (a hash keyed with a secret) of that message through `crypto.createHmac('sha256', secret)`. The expected signature is the prefix `sha256=` followed by the hex digest.